**Tool runner in Rust?**

*Building a Claude agent in Rust. Where's the tool runner?*

Rust doesn't have one, so write a manual agentic loop: your own code calls the Claude API, executes the tools that Claude requests, sends back the results, and repeats until Claude stops calling tools.

The tool runner, the SDK helper that automates this loop, ships in beta in seven Claude SDKs: Python, TypeScript, Java, Go, Ruby, PHP and C#. If part of your system is written in one of those languages, the runner is an option there. For the Rust code, the manual loop is the route to take.